**Forty columns come back from the ticket system: what should Claude get?**

Only the fields needed for reasoning about the next step. Passing along everything uses up context, and the relevant information becomes harder for Claude to pick out. When choosing how to label each ticket in the result, prefer something stable and semantic, such as a UUID or a slug, over an opaque internal reference. For tools defined through the Claude API, this practice is described as returning only high-signal information.